**Does `budget_tokens` start over after every tool call, or is it shared across the loop? I use manual extended thinking with interleaving on Claude Opus 4.5.**

It's shared. With interleaved thinking, where Claude thinks between tool calls, the budget covers all `thinking` blocks in one assistant turn, and that turn is the whole tool-use loop. For that reason the Claude API lets `budget_tokens` exceed `max_tokens` in this case. Without interleaving, the ordinary rule for manual extended thinking (`thinking: {"type": "enabled", "budget_tokens": N}`) applies: the budget must be less than `max_tokens`, which leaves room for the response. On Claude Opus 4.5, which is deprecated on Anthropic-operated platforms, interleaving needs the `interleaved-thinking-2025-05-14` beta header. The budget is a target for thinking tokens, not a strict cap.